A vice president of engineering at a logistics company has approval to bring an AI coding tool to several hundred developers, and she wants to know in what order to do things. Anthropic's guide "Scaling agentic coding across your organization" addresses this in Chapter 03, which covers rolling out Claude Code. It says the most successful agentic coding rollouts "follow a deliberate expansion strategy that builds expertise and enthusiasm organically."

The strategy has three steps. First, start with power users, a pilot group of developers already comfortable with AI-assisted tools. Second, launch with a hackathon, where those pilot users mentor everyone else. Third, scale through internal expertise, as the pilot users become internal consultants and the organization eventually runs its own workshops. Anthropic presents this sequence as what it has seen work.